If the right Skill is chosen less reliably as more Agent Skills are loaded, the cause may be crowding in the system prompt. Every active Skill puts its name and description there, and these entries compete for Claude's attention, so relevant Skills can be overlooked altogether. Running the evaluation suite as the set grows shows where performance begins to fall, and that is the point to stop. The quantity being measured is called recall accuracy.